Sometimes a person who has downloaded the single-cell-rna-qc skill's ZIP file cannot find skills or the Add option in Claude.ai, which are needed to upload it. The next step depends on the plan. On Team or Enterprise, the person to contact is the team admin. Otherwise, the individual user searches Settings and confirms that the setting named "Code execution" is turned on.